**Unchanged code, new rejections: check the message before the payload**

A request body that worked yesterday can be refused today without any edit to it. One explanation on the Claude API is that spending has reached an organization or workspace limit you configured, which is reported with the same status as a malformed request: 400 `invalid_request_error`. The message text shows whether a format or content fault is being named. For limits on the Claude Code workspace, the refusal can be a 429 rather than a 400.